**Q: My understanding is that the Claude Security action works without installing the Claude GitHub App. Have I got that right?**

You have. The Claude Security GitHub Action needs no GitHub App at all, and Anthropic advises installing the Claude GitHub App only if you need it for another Claude feature.

The reason is a risk that the App adds. When the job has the `id-token: write` permission, a step that runs outside the scan's sandbox can obtain the Claude GitHub App's token, and that token can write to the repository. The sandbox restricts the scan itself, giving it no network, no `sudo` and not the job's token, but steps outside it are not held by those limits. If security scanning is your only use of Claude on the repository, leave the App uninstalled.